**Troubleshooting: creating a Claude Enterprise invite fails**

These entries cover `POST /v1/organizations/invites` in the Admin API when it is called for a Claude Enterprise (claude.ai) organization.

**The 400 error names an existing invite or member.** The email address is already in use in the organization. Either a pending invite exists for it, or it belongs to a current member. The error identifies which resource is in the way. If it is an invite, fetch it with `GET /v1/organizations/invites/{invite_id}`, which needs the `read:members` scope. The Python SDK call is:

```python
client = anthropic.Anthropic()

invite = client.organization.invites.retrieve("invite_01QrStUvWxYzAbCdEfGhIj")
print(f"status: {invite.status}")
```

**The 400 error occurs because no seat is free.** Some plans draw members from a finite pool of seats. On those plans, each invite claims a seat from the lowest tier that still has one available. When every seat is taken, the API rejects the request and does not buy another. Add seats through the organization's plan management, then send the request again. Choosing a different tier in the request is not possible, because the endpoint has no tier parameter.

**The organization provisions users from an identity provider.** An organization whose identity provider provisions users automatically, through JIT or SCIM, cannot create invites through the API at all. Changing the request body does not lift this restriction.

**The `role` value is wrong.** An invite's role has to be `user` or `managed`.